In self-hosted Claude Managed Agents, `metadata.user_id` is a request-body field with two consequences for intermediaries. First, on calls that carry it, such as calls to the Claude API or Microsoft Foundry, a proxy or gateway of your own has to accept it, since rejecting it makes every model call fail. Second, when a model gateway or proxy forwards a call to another provider, the field can be forwarded too.